**How do I make Claude always call my `get_weather` function when I go through the OpenAI SDK? I planned to name it in `tool_choice`.**

That plan fails on some models. With Anthropic's OpenAI SDK compatibility layer, certain Claude models answer a forced tool call with a 400 error, and forcing covers both forms of `tool_choice`: a named function like your `get_weather`, and the value `"required"`. Switching from one form to the other won't get around the error on those models.

Set `tool_choice` to `"auto"` instead. That value doesn't force a tool call, so write your code to handle a response in which the function wasn't called. If you compare several Claude models in one harness, `"auto"` avoids this 400 error on the models that reject forcing.